**`entryId` and `apiKey` in Zoom Contact Center**

`entryId` and `apiKey` are the two credentials named in the Contact Center Web 5-Minute Preflight Runbook of the partner-built Zoom plugin, in Anthropic's knowledge-work-plugins repository. According to the runbook, `entryId` serves chat, video and ZVA entry points, while `apiKey` serves scheduled callback and campaign/tag use cases. If the integration needs in-client app behavior, the runbook also calls for verifying the Zoom App credentials and the required scopes.